**One request, no redirects: registering the issuer**

A connector's setup endpoint gets exactly one call from Claude, and a redirect from it won't be followed, so the URL has to answer directly. The call is a `PUT` with a bearer setup token and a JSON body holding the issuer URL. A server that accepts it replies `200 OK`, including the workspace's tenant ID when the product has one.

```http
PUT /ema/trusted-issuer HTTP/1.1
Host: auth.example.com
Authorization: Bearer setup-access-token
Content-Type: application/json

{"ema_issuer": "https://identity.anthropic.com/issuers/<issuer-id>"}

HTTP/1.1 200 OK
Content-Type: application/json

{"aud_tenant": "your-tenant-id"}
```

This exchange of `ema_issuer` for `aud_tenant` at the `ema_setup_endpoint` completes express admin setup for Enterprise Managed Auth on Claude Team and Enterprise plans.